`issue-poller.yml`, `agent-builder.yml` and `stop-agent-on-close.yml` are the three workflows, out of 5 GitHub Actions workflows in the archived riv2025-long-horizon-coding-agent-demo repository, that control agent sessions. `issue-poller.yml` runs on a cron every 5 minutes, polls GitHub for approved issues, detects stale sessions and triggers `agent-builder.yml`. That second workflow runs on `workflow_dispatch`, checks approval, acquires a lock and invokes an AWS Bedrock AgentCore session via `invoke_agent.py`. `stop-agent-on-close.yml` stops the running AgentCore session when an issue is closed.